An application still pinned to a 4.x Claude model can have Claude reason ahead of its reply if the model is one of these: `claude-haiku-4-5-20251001`, `claude-opus-4-5-20251101`, `claude-sonnet-4-6`, `claude-opus-4-6`, `claude-opus-4-7`, or `claude-opus-4-8`. These six are the Claude 4.x entries among the supported models of the Claude Platform feature called thinking.